`Unable to Move Resource State` is the message that halted a plan for a developer building a podcast transcript search tool. He had a workspace declared as `anthropic_workspace` in the Anthropic Terraform provider and wanted it declared as `anthropic_beta_workspace`. Because `moved` blocks had worked for earlier relabelling, he wrote one pointing from the old declaration to the new.

A Terraform `moved` block changes a resource's address, but it can't change the resource's type. `anthropic_workspace` and `anthropic_beta_workspace` are two different types, so the plan stops with that error.

This particular conversion has its own procedure. He should delete the `moved` block and follow the steps on the Terraform Registry reference page for `anthropic_beta_workspace`, at https://registry.terraform.io/providers/anthropics/anthropic/latest/docs/resources/beta_workspace.